Aiko is reworking the checkout screen of a mobile shop and isn't sure which approach is right. She expects to look at each change, dislike part of it, and ask for something different. Handing over the whole job and waiting for a finished result would mean discovering a wrong turn only at the end.

Work that needs frequent course correction belongs in a local Claude Code session, meaning one that runs on her own machine in Claude Desktop, her terminal, or her IDE. A local session gives immediate feedback, so Aiko can adjust direction while Claude works. A cloud session, which runs Claude Code on cloud infrastructure, is built for assigning a task and coming back to the completed work. Aiko should open the project locally, make a request, review what changed, and redirect Claude based on what she sees.